**Q: For RED clauses, I assume `/review-contract` just says "send this to senior counsel" and moves on without any analysis?**

It does considerably more than route the clause. When a deviation is RED (Escalate), the `/review-contract` skill in the Legal plugin of Anthropic's knowledge-work-plugins repository tells Claude to explain the specific risk that makes it a RED flag. Claude is also told to describe what the standard market position looks like and to provide market-standard alternative language. It should estimate the business impact and the potential exposure, and then recommend an escalation path. The clause itself still requires senior counsel review, outside counsel involvement, or business decision-maker sign-off, and the analysis is not legal advice.